# Where the credentials go when an agent works with GitHub

GitHub can appear in two places in a Claude Managed Agents (beta) setup, and each place gets its credentials differently.

**As an MCP server.** The agent declares the server in the `mcp_servers` array of its CreateAgent body:

```json
{ "type": "url", "name": "github", "url": "https://api.githubcopilot.com/mcp/" }
```

An agent may list up to 20 servers, each under a unique `name`. (The neighboring arrays are larger: `tools` allows 256 entries and `skills` allows 500.) This entry contains no secret. MCP authentication comes from vault credentials, which a session receives through the optional `vault_ids` array on CreateSession. The same vault credentials also cover environment variables.

**As a mounted repository.** The session lists the repository in `resources`, and the token is part of that entry. Both `url` and `authorization_token` are required. The `mount_path` is optional and falls back to `/workspace/<repo-name>`. The `checkout` takes a branch by `name` or a commit by `sha`, and omitting it selects the default branch.

A session that uses both routes looks like this:

```json
{
  "agent": "agent_abc123",
  "environment_id": "env_abc123",
  "vault_ids": ["vlt_abc123"],
  "resources": [
    {
      "type": "github_repository",
      "url": "https://github.com/owner/repo",
      "authorization_token": "ghp_...",
      "checkout": { "type": "branch", "name": "main" }
    }
  ]
}
```

Because `mount_path` is absent, this repository lands at `/workspace/repo`. The `vault_ids` entry serves the MCP server, and the `authorization_token` belongs to the repository resource, where it is a required field.